**Q: `run_morning_digest.py` in commerce-agents exited with status 2. What does that mean?**

Exit status 2 means that no credential worked. The script, which runs the merchant agent's morning digest unattended in Anthropic's commerce-agents repository, uses `merchant_agent_runtime`, the Messages API runtime. That runtime's default client reads its credential from one of two environment variables: `ANTHROPIC_API_KEY` or `ANTHROPIC_AUTH_TOKEN`. Check that the job's environment supplies one of them and that its value is valid.

The other failure code is exit status 1, which covers any other failure. A 2 therefore points you to the credential, while a 1 tells you that something else went wrong.